**So are professionals handing Claude Cowork their expert decisions, or something else? I'd like to picture what this looks like in a real job.**

Anthropic's reading of its May 2026 data was that people use Claude Cowork to assemble and structure the information they can use to act on their expertise. It offered three hypothetical illustrations. A lawyer might have Cowork handle document formatting and filing, leaving more time to apply legal judgment to challenging cases. A hiring manager might use it to schedule meetings and synthesize interview feedback, then spend more time on candidate conversations and evaluating work samples. A team lead might have it produce the slide deck explaining a difficult decision, freeing them up to make those tough calls.